An endpoint engineer at a publishing house reads that an older release of a design program has a security flaw. He needs to learn which company devices still have that release, and he suspects that most of them belong to the art department.

The Zscaler plugin for Claude can answer from ZDX data, ZDX being Zscaler's digital experience product. Its `zdx-audit-software-inventory` skill audits the software inventory across the organization's devices. It lists installed software, filters by location, department, or user, and drills into specific software version details. For him, the department filter narrows the list to the art team, and the version details show the release. The plugin also provides a slash command that audits software inventory across devices using ZDX data for compliance and vulnerability assessment:

```
/audit-software
```